**HIPAA readiness, Inference hooks and the `thread` field**

If an organization on the Claude API has turned on HIPAA readiness or Inference hooks, its multi-turn applications can't have the Messages API hold a conversation between requests with `"thread": {"type": "create"}` and later continue requests. The restriction comes from the organization's configuration, so check both settings before designing a long chat or tool loop around server-side storage. The feature excluded by these settings is message threads, a beta under the `message-threads-2026-08-12` header.